The `ant` CLI owns the control plane in the recommended Claude Managed Agents setup, meaning it handles creating and updating agents and environments. Both are written down as version-controlled files and synced with this command:

```bash
ant apply
```

Application code owns the other half, the data plane: it runs sessions using the agent ID it has stored. In-code creation calls such as `client.beta.agents.create` in the Python SDK remain available for situations where agents have to be provisioned programmatically.